**Worked example: one global session from a US-pinned agent**

A shared agent in Claude Managed Agents (beta) runs on US inference, and a single session needs to run in the `global` geography. The code below uses the Python SDK, with `client` as an `anthropic.Anthropic()` instance and `env` as an existing environment.

First comes the shared agent. Its `inference_geo` goes in the `model` config, the same place as `effort` and `speed`, and may be `"global"` or `"us"`.

```python
BETAS = ["managed-agents-2026-04-01"]
MODEL = "claude-sonnet-5-5"

researcher = client.beta.agents.create(
    name="us_records_analyst",
    model={"id": MODEL, "inference_geo": "us"},
    system="You answer questions about the records you are given, concisely.",
    tools=[{"type": "agent_toolset_20260401"}],
    betas=BETAS,
)
```

That pin is the default for every session created from the agent. Editing the agent is unnecessary for a one-off. An `agent_with_overrides` object passed to `sessions.create` swaps the model config for that session only.

```python
override = client.beta.sessions.create(
    agent={
        "type": "agent_with_overrides",
        "id": researcher.id,
        "model": {"id": MODEL, "inference_geo": "global"},
    },
    environment_id=env.id,
    title="One-off, global geography",
    betas=BETAS,
)
print(override.agent.model.inference_geo)
print(client.beta.agents.retrieve(researcher.id, betas=BETAS).model.inference_geo)
```

The first line shows the session's geo, `global`. The second shows that the agent resource is still pinned to `us`.

Two conditions govern the example. The workspace has to permit both geos: each must be in `allowed_inference_geos`, or that field must be `"unrestricted"`. A disallowed geo on the agent is a 400 at save, and the override is held to the same membership rule. Second, in a multiagent roster the coordinator and all members must share one geo or all be unset, and an override does not lift that requirement.